Two graduate students share a university server. One is told the disk is full when Claude runs a command. The other gets a similar failure, yet the drive shows plenty of room. In Claude Code, the message wording says whose files must go from the volume holding Claude Code's temporary directory, where command output is saved.

| Message | What to delete |
| :- | :- |
| `Disk full: this computer's volume` or `disk is full (ENOSPC)` | Unneeded files anywhere on that volume |
| `Disk quota used up:`, `disk quota is used up (EDQUOT)`, or `Disk full: a test write` | Your own files on that volume, even if it still shows free space |

The first student can clear any unneeded files on the volume. The second, whose message reads `Disk quota used up:`, has to remove her own files despite the free space. Each then has Claude run the command again.